**Q: I heard MCP has a workshop going on about community values. Will the outcome be public, and who's responsible for it?**

The MCP Governance Working Group is responsible. Stewardship of the Model Context Protocol project's stated community values is part of its scope, and that includes landing the values workshop as a public artefact under `docs/community/`. The group's charter describes the workshop as in progress, so publication is planned work and not something it reports as finished. The `docs/community/` location is also where the group stewards other governance content, including the governance, contributor-ladder, communication, and antitrust material, so the values artefact is meant to live in the same directory.